# Review: adding a server to an MCP tunnel Helm install

**Context.** A Claude Enterprise MCP tunnel runs on Kubernetes from the Helm chart, with the chart's egress policy on. After a new route was added, the tunnel's proxy began logging `upstream connection failed`. The proposed change to `values.yaml` adds the new MCP server as the only entry in `networkPolicy.egress.mcpServers`, which was empty. It also turns IP validation off "in case the address gets rejected next."

**Comment 1: the diagnosis is reasonable.** With the egress policy on, this top-level value needs the server, and its absence is a cause to check for both `upstream connection failed` and `DNS lookup failed`. Please also confirm from the proxy's pod that the route's host and port are right, that DNS works, and that no firewall or other network policy blocks the path.

**Comment 2: one entry is not enough.** Existing servers in the release's namespace are covered by the default rule, which allows all pods in that namespace. The first entry in `networkPolicy.egress.mcpServers` ends that rule. List the other MCP servers in the same change.

**Comment 3: restore IP validation.** It should stay on. If the proxy later logs `IP validation failed`, look up the server's hostname from a pod in the cluster:

```bash
dig +short docs-mcp.example.corp
```

On a non-Helm install, the same lookup runs on the proxy's host. Judge the returned address first, and allow another address range only when that address is legitimate.

**Verdict.** Changes requested: list the remaining servers, keep IP validation enabled, then apply the change.